# How the cookbook-audit skill divides a notebook into sections

Anthropic's claude-cookbooks repository on GitHub holds code and guides for developers building with Claude. It also contains cookbook-audit, a skill defined in `.claude/skills/cookbook-audit/SKILL.md` that directs Claude to review a cookbook notebook against a rubric. Part of that rubric describes which sections a notebook should have, and it sorts them into three levels.

Three sections carry the label "Required": the Introduction, Prerequisites & Setup, and the Main Content. The fourth numbered section, the Conclusion, is labeled "Recommended" instead.

Even at that lower level, the Conclusion has a list of contents that it must include. It needs a recap that returns to the learning objectives, the bullet points in the introduction that state what the reader will be able to do by the end. It needs a summary of the key points of what was accomplished. Application guidance follows, showing how the lessons carry over to the user's own context. The last element is next steps, meaning related resources or ideas to pursue.

The third level consists of seven optional sections: How It Works, When to Use This, Limitations & Considerations, Troubleshooting, Variations, Performance Notes, and Further Reading. Each has a short definition in the skill. How It Works gives a brief explanation of the mechanism underneath the technique. When to Use This identifies the use cases and contexts where the approach is appropriate. Limitations & Considerations collects caveats, failure modes and constraints, and Troubleshooting pairs common issues with their solutions.